A cache read in Claude API prompt caching begins at the breakpoint, the block marked with `cache_control`. The system computes the prefix hash there and checks for a matching entry. Without a match, it performs a lookback: it steps backward one block at a time and compares the prefix hash at each earlier position with what the cache holds. The lookback can match only entries that prior requests wrote. It does not detect stable content behind the breakpoint and cache it.